Launching a session on a real browser or device, running an accessibility or visual check, or pulling failure logs can each be requested with a plain English prompt, as one Claude marketplace listing describes it. Creating test cases and runs and obtaining AI root cause analysis work the same way. The listing belongs to the BrowserStack plugin, which files these abilities under "Test with natural language."